The `confirm` step of the Claude Managed Agents (beta) TypeScript reference loop asks the user about a tool call and sends the answer as a `user.tool_confirmation` event. It runs whenever a call's state is `ask`, whether the call is for a custom tool, a built-in tool or an MCP tool. `approvedByUser` is the developer's own prompt function, and `send` posts the event to the session.

```typescript
const approved = await approvedByUser(call.name, call.input, signal);
await send(
  {
    type: "user.tool_confirmation",
    tool_use_id: call.id,
    result: approved ? "allow" : "deny"
  },
  signal
);
```